# Which listing technique answers which question?

Administrators of a Claude Enterprise organization query their plugin inventory with `GET /v1/organizations/plugins`, a Plugins API endpoint called with an Enterprise Admin API key. Three common questions call for three techniques.

**"What does the organization itself own?"** Filter on the owner type and iterate. In the Python SDK:

```python
client = anthropic.Anthropic()

plugins = client.organization.plugins.list(owner_type="organization", limit=20)

for plugin in plugins:
    print(f"{plugin.id}: {plugin.name}")
```

No pagination code is required, because iteration fetches additional pages automatically.

**"What belongs to this person?"** Send the member's ID, which starts with `user_`, as `owner_user_id`:

```
GET /v1/organizations/plugins?owner_user_id=user_...
```

The filter keeps working after the member has left the organization. Be careful with a blank result. An `owner_user_id` matching nothing in your organization produces an empty page rather than an error, and `marketplace_id` does the same. Zero rows could therefore mean that the member has no plugins or that the ID is wrong.

**"What has appeared since Monday?"** A date filter is the wrong tool. Suppose Monday's listing ran at 09:00 and a plugin enters the list on Tuesday with a `created_at` from the week before, which can happen. A request with `created_at[gt]` set to Monday 09:00 leaves it out. Keep Monday's `id` values instead, fetch the full list again, and treat every `id` absent from Monday's set as new.